The CMakeLists.txt template in the Zoom plugin's Meeting SDK Windows reference is offered as an alternative to configuring Visual Studio project properties. It requires CMake 3.16 and C++11, finds jsoncpp and CURL, adds three SDK header folders and two link folders under `SDK/x64`, and links three libraries. An excerpt follows; `YourApp` is the template's executable target.

```cmake
cmake_minimum_required(VERSION 3.16)
set(CMAKE_CXX_STANDARD 11)
set(CMAKE_CXX_STANDARD_REQUIRED ON)

find_package(jsoncpp CONFIG REQUIRED)
find_package(CURL REQUIRED)

include_directories(
    ${CMAKE_SOURCE_DIR}/SDK/x64/h
    ${CMAKE_SOURCE_DIR}/SDK/x64/h/meeting_service_components
    ${CMAKE_SOURCE_DIR}/SDK/x64/h/rawdata
)
link_directories(
    ${CMAKE_SOURCE_DIR}/SDK/x64/lib
    ${CMAKE_SOURCE_DIR}/SDK/x64/bin
)

target_link_libraries(YourApp
    sdk.lib
    JsonCpp::JsonCpp
    CURL::libcurl
)
```